**Q: The maintenance commands for our Claude Enterprise MCP tunnel all say `mcp-tunnel`, but we called our install something else. What else do they assume?**

Unless a step says otherwise, these defaults hold. Helm commands use `values.yaml` and the name `mcp-tunnel`. Docker Compose commands run in the install's deployment directory. An install with another install name uses that name in place of `mcp-tunnel` in each step and command, including in related procedures that a step sends you to.

For example, an install named `tunnel-east` reads its server certificate's expiry date like this, with both occurrences replaced:

```bash
kubectl -n tunnel-east get secret tunnel-east -o jsonpath='{.data.tls\.crt}' | base64 -d |
  openssl x509 -noout -enddate
```